**Simplest curl for plugin usage?**

*New to Anthropic's org analytics. What's the smallest request that shows how our plugins are being used?*

Call the Claude API's beta Get Plugin Usage endpoint with an API key that has the `read:analytics` scope:

```bash
curl https://api.anthropic.com/v1/organizations/analytics/plugins \
    -H 'anthropic-version: 2026-10-21' \
    -H "Authorization: Bearer $ANTHROPIC_API_KEY"
```

It is a GET request. The key travels as a bearer token in the `Authorization` header, read here from the `ANTHROPIC_API_KEY` environment variable, and the `anthropic-version` header is set to `2026-10-21`. A successful call returns per-plugin install and invocation usage for your organization in a `data` array, sorted by plugin name, along with a `next_page` cursor.